PR Steward, the Claude agent that fixes problems on GitHub pull requests, starts by itself in a repository where it is set to **On**. It begins when you open a pull request, reopen one, or mark a draft as ready for review. It also begins at the next push to an open pull request that it hasn't started on before. A bot's pull request differs: there it starts automatically only after a check fails. PR Steward is in public beta on Team and Enterprise plans.